Wei works in accounts payable and matches vendor charges by their wording. This month the familiar Standard and Premium lines for Claude are missing, and a differently named line has appeared. She wonders whether someone bought a new product.

The Claude Enterprise seat migration explains it. When Anthropic converts an organization's seats, three things change:

- Seat type labels go from Standard/Premium to Claude Enterprise.
- Billing line items use the new Claude Enterprise seat name.
- SCIM group mapping labels may need updating.

Wei can update her matching to expect the Claude Enterprise seat name. The third item belongs to her IT colleagues. If the company provisions users through SCIM, which syncs accounts from its identity provider, they should check whether the group mapping labels need to be updated for the new seat.